**Signing MCP Registry DNS logins with a key in Google Cloud**

A publisher can have `mcp-publisher` sign for DNS authentication to the official MCP (Model Context Protocol) Registry, in preview, with a key created through gcloud rather than a local `key.pem`. Once `gcloud auth login` has run, the project is set and a global keyring exists, this creates an Ed25519 asymmetric signing key:

```bash
gcloud kms keys create "${MY_KEY_NAME}" --default-algorithm=ec-sign-ed25519 --purpose=asymmetric-signing --keyring="${MY_KEYRING}" --location=global
```

Signing also needs Application Default Credentials, enabled by `gcloud auth application-default login`. This is the Google KMS option.